Having just opened a dog-grooming salon, Fennimore has linked none of his business tools to Claude and assumes he must do that first. In Anthropic's Small Business plugin, the four "Build & meta" skills require no connectors, so he can begin immediately.

`smb-onboard` can use any connector, but without one it interviews him and recommends what to connect. Saying "get me started" begins the plugin's setup. `brand-style` can read his website via WebFetch; lacking a site, he describes the brand in plain words, and if he skips that step the house default applies.

`build-connector` lists Emergent and Zapier as optional, and it is the skill that builds a link to a tool not listed for another skill. `build-agent` optionally uses whatever tool it is building against.